A late result, meaning a `tool_result` that follows an earlier result of the same async call, has to be matched to its call by the Claude Messages API. A mistyped or mixed-up `tool_use_id` prevents the match, and the cure is the correct ID. Placement can prevent it as well. If the call lives in a message thread, the continue request's first message should have the late result before any text. When a result isn't a call's first and matches no async call, the API returns the 400 ``unexpected `tool_use_id` found in `tool_result` blocks``.